A library's catalog assistant gives Claude three functions: search titles, check availability and place a hold. The developer maintains a `switch` statement that matches each request from the model to a function, plus code to send each result back.

The tool helpers in the Anthropic TypeScript SDK replace that plumbing. A tool is a function that the model can call in the Messages API, and its input is described with either a Zod schema or a JSON Schema. The tools are then run with `client.beta.messages.toolRunner()`, a method in the SDK's `beta` namespace.

The tool runner passes the inputs that the model generates into the right tool and passes the result back to the model. For the catalog assistant, the three tools go in the `tools` array of the `toolRunner()` call, and the `switch` statement and result-forwarding code can be deleted.